The bookkeeper at a small bakery-ordering app can't find a bill from Anthropic for last month's Claude usage and asks the developer where it went. The app calls Claude Models on Google Cloud (Google managed), and Google Cloud is the party that invoices for that offering. Prices are published on Google Cloud's Generative AI pricing page.

To match the invoice against those prices, the developer also needs to know which endpoint type the app uses, since price depends on it. The type follows from the region value passed when the client is created: `"global"` for the global endpoint, `"us"` or `"eu"` for multi-region, and a named region such as `"us-east5"` for regional. On Claude 4.5 and later models, multi-region and regional endpoints cost 10 percent more than global endpoints.